**I followed the Claude Cookbooks Voyage AI example and used NumPy to pick the best match out of six documents. My real corpus is large and I want the top several matches. How should I do that?**

What you want is a K-nearest search: finding the K embedding vectors closest to your query's vector. The small example in the Voyage AI embeddings guide of the Claude Cookbooks scores every document and keeps the best one, where `doc_embds` holds the document embeddings and `query_embd` the query's:

```python
similarities = np.dot(doc_embds, query_embd)
retrieved_id = np.argmax(similarities)
```

For finding the K nearest embedding vectors over a large corpus, the guide recommends a different route, which is to use the capabilities built into most vector databases.